**Will a newly added member see old attestation comments?**

*Someone joins our team next week and gets access to claude.ai's Security posture page. Presumably they'll only see comments written from then on?*

They'll see earlier ones as well. Role does not change which comments the Security posture page displays. A member with **Can view** or **Can manage**, the two settings in a custom role's **Security posture** row, sees every comment that the page displays to an Owner. That includes:

* comments saved by other members
* comments saved before the member got access
* "reasons," the page's term for comments on an accepted risk for an automatic control or an information-only control

Granting either setting gives the member access to all of these comments.